Ten is the maximum number of people who can be named to try a Linked billing app on Claude Platform (beta), and every app has a list of its own. Matching is strict about characters but not about capitalization. For a Claude account at `name@example.com`, the entry `Name@Example.com` matches, while `name+test@example.com` does not, because it's a different address. These are the rules of the **Test users** list.